**How to create and continue a message thread with plain Python SDK requests**

A message thread (beta) lets the Claude Messages API hold a conversation briefly, so later requests can omit the history. These steps set the `thread` field by hand on `claude-opus-5-6`. The beta is offered on Microsoft Foundry, Claude Platform on AWS, Claude Models on Google Cloud (Anthropic managed) and the Claude API.

1. Pass the beta header `message-threads-2026-08-12` on every request of the thread.
2. Build the first request as you normally would, with all messages so far, `system` and any `tools`. Add `thread={"type": "create"}`. The API saves the conversation and Claude's reply under the `id` of the response.
3. For the next turn, include only messages written since that response, and point `previous_message_id` at its `id`. Omit `system` and `tools`, because the thread retains what the create request set.
4. Keep chaining. A third turn would use `second.id`.

```python
import anthropic

client = anthropic.Anthropic()

first = client.beta.messages.create(
    model="claude-opus-5-6",
    max_tokens=1024,
    cache_control={"type": "ephemeral"},
    system="You are a travel assistant. Keep replies short.",
    messages=[{"role": "user", "content": "I want to visit Lisbon."}],
    thread={"type": "create"},
    betas=["message-threads-2026-08-12"],
)

second = client.beta.messages.create(
    model="claude-opus-5-6",
    max_tokens=1024,
    cache_control={"type": "ephemeral"},
    messages=[{"role": "user", "content": "Which month is best?"}],
    thread={"type": "continue", "previous_message_id": first.id},
    betas=["message-threads-2026-08-12"],
)

for block in second.content:
    if block.type == "text":
        print(block.text)
```

Both responses are ordinary messages. The top-level `cache_control` is optional and requests prompt caching on each turn. Removing it leaves the small continue request unchanged in what it sends, but caching then happens only if you place cache breakpoints yourself.